**Q: I raised the maximum session duration on the IAM role we connected to Claude Tag. That gives Claude longer sessions, right?**

It doesn't. In Claude Tag's federated agent access, an AWS role session lasts 1 hour, whatever maximum the role allows. The role session is what Claude gets when its identity token is exchanged for AWS credentials, and that exchange doesn't ask AWS for a longer session. Because nothing longer is ever requested, raising the role's maximum session duration has no effect. Plan on 1 hour for each role session that Claude opens through the AWS role connection.